# Checklist: why was Claude's Google Cloud request refused?

When IAM allows a call but Claude Tag's Agent Proxy refuses it, the federated Google Cloud identity's **Block requests that mint new credentials** setting may be the cause. Work through four questions, which reflect current behavior that may change.

1. **Which service is it?** Some are refused for all requests, whether named in host or path. Among them are Secret Manager, Cloud KMS, IAM, IAM Service Account Credentials, Security Token Service, API Keys, Google Kubernetes Engine, Cloud Build, Cloud Shell, Dataproc, AlloyDB, Cloud SQL Admin, Workflows, Cloud Scheduler, Cloud Tasks, and the Google Workspace Admin SDK.
2. **What is the method called?** On other services, the name is matched. Examples are `generate`, `refresh`, `exchange`, `fetch`, or `acquire` methods ending in `Token`, `Key`, `Secret`, or `Password`; `signJwt` and `signBlob`; `setIamPolicy` on any resource; and Compute Engine `setMetadata`. Reads like `getIamPolicy`, `testIamPermissions`, and `tokeninfo` go through, as does Bigtable's `generateConsistencyToken`.
3. **How is it sent?** gRPC, gRPC-Web, and `$rpc` framing are refused, along with form bodies (`multipart/form-data`, `application/x-www-form-urlencoded`) and `oauth2.googleapis.com/token`. A path starting with `/batch` must be replaced with separate calls.
4. **Is it Cloud Storage?** In the JSON API, creating HMAC keys is refused, and so is `POST`, `PUT`, or `PATCH` on IAM or ACL settings. A query parameter with `action` in its name is refused too, which includes XML API HMAC key requests. List, update, or delete those keys through the JSON API.

If Claude needs a refused service, remove the identity from the **Cloud roles** table and reconnect it with the checkbox cleared, relying on IAM alone.